A consultancy sells a data-cleaning agent in which Claude requests shell commands. One client buys its AI services through Amazon, another through Google, and a third through Microsoft. The lead developer is considering a home-made command tool in case Anthropic's is missing or experimental on some of those clouds.

Anthropic's bash tool, which has Claude name commands for the application to run in its own session, is stable on each of these platforms:

- Claude API
- Amazon Bedrock, including bedrock-runtime
- Claude Platform on AWS
- Claude Models on Google Cloud, both Anthropic managed and Google managed
- Microsoft Foundry

All three clients' clouds are covered, so availability gives no reason for a home-made tool. The current version is `bash_20250124`, which requires no beta header.